**Posting PR links to Slack, deleting tasks and copying in Claude Code**

Automatic posting of pull request URLs to Slack channels reached Claude Code on January 27, 2026, provided it was configured via MCP tools; the skill responsible was `/commit-push-pr`. Version 2.1.20 also opened a command to every user, namely `/copy`. Deleting tasks became possible in the same version, through the `TaskUpdate` tool.